Long ago, an administrator at a software consultancy built a role meant to give contractors Claude Code and nothing else. She now notices that those contractors can hold conversations with Claude on the web, though she never switched that on. The consultancy uses a Claude Enterprise plan, where custom roles define feature access for members whose role is "Custom."

The explanation is a default. The Chat capability, which gives access to chat on web, desktop, and mobile apps, is enabled by default for all custom roles, including ones created before the capability was added. To restrict it, she goes to Organization settings > Roles, edits the contractors' role, and toggles Chat off. A contractor who holds another custom role that still grants Chat keeps access, since any one role granting a feature is enough.